**Why one app is listed above another**

A wedding photographer named Ingrid asks Claude to help plan travel to an out-of-town shoot. Claude offers two apps she has linked, TripAdvisor and Booking.com, one ahead of the other. She considers picking the second on principle, figuring the top spot goes to a business partner.

That workaround isn't needed. When several connected apps (outside apps linked to Claude) could help with a request, the order Claude shows them in reflects what is likely useful to the person asking. Partnership arrangements don't determine it, and Claude accepts no payment for recommending an app. Ingrid can read the first position as Claude's estimate of usefulness for her trip. The decision remains hers: she chooses either app, whatever its position, and Claude continues from there.